**`--admin` vs `--scope "org:admin"` on `ant auth login`: same thing?**

They differ, and the difference decides whether the token can reach Claude. Both ask for `org:admin`, the privileged OAuth scope for organization-administration endpoints, but one adds and the other replaces.

With `--scope "org:admin"`, the Anthropic CLI drops the scopes a login would otherwise request and asks for `org:admin` by itself. A token with only that scope can't call Claude.

With `--admin` (`ant` 1.39.0 or later), `org:admin` joins the scopes the login already requests, so other commands continue to work. That doesn't hold if the profile already stores `org:admin` alone. Either way, the server grants the scope only to a role that has it.